In the Claude Platform documentation, Prompting best practices collects Anthropic's advice on writing prompts for Claude. The guide contains general prompting guidance as well as model-specific guidance, so a developer working with Claude Fable 5.2 or Claude Haiku 5.5 can consult one resource for both kinds. It is the reference Anthropic names for prompting the current Claude models.